`tool_configuration`, `tool_configuration.enabled` and `tool_configuration.allowed_tools` are the three deprecated fields from the `mcp-client-2025-04-04` version of Claude's MCP connector, the beta Messages API feature for remote Model Context Protocol (MCP) servers. Each has a replacement:

| Deprecated field | Type | Use instead |
| --- | --- | --- |
| `tool_configuration` | object | An MCPToolset (`"type": "mcp_toolset"`) in `tools` |
| `tool_configuration.enabled` | boolean | `default_config.enabled` in the MCPToolset |
| `tool_configuration.allowed_tools` | array | The allowlist pattern with `configs` |

An old `enabled` value of `false` carries over as:

```json
"default_config": {"enabled": false}
```